**Q: I keep wanting to add more filters to my customer profile so the leads are more precise. Does lead-finder set a limit, and is anything off the table?**

It does set one. The guide for the lead-finder skill in Anthropic's Small Business plugin says an Ideal Customer Profile, the description of a business's best customers, should have no more than five criteria. Its reason is that every additional filter shrinks the result set geometrically: five is usually enough to find look-alikes, while eight finds nobody. The guide also excludes anything the owner can't act on, and its example is "Companies with strong internal culture," which it says is not a targeting criterion. Dimensions on which the best and worst customers look the same are left out as well.